When a GitHub repository attached to a Claude API Managed Agents session (beta) needs a new credential, the token on that resource can be replaced by posting a fresh `authorization_token` to `/v1/sessions/{session_id}/resources/{resource_id}`. This is token rotation, and for now it is limited to `github_repository` resources. The endpoint that performs it is Update Session Resource.